`unwrap`, a method on `client.beta().webhooks()` in the Anthropic Java SDK, does three jobs for an incoming Claude Managed Agents (beta) webhook. It checks the signature, checks the timestamp, and parses the event. When verification does not succeed, it throws `AnthropicWebhookException`. Its input is the request body as received plus the request headers.

```java
var webhookEvent = client.beta().webhooks().unwrap(UnwrapWebhookParams.builder()
    .body(rawBody)
    .headers(Headers.builder().putAll(requestHeaders).build())
    .build());
```